**Five business days waiting on the customer**

Five business days is how long an inquiry can sit waiting on the customer before it counts as stale, unless the plant has named another figure. While no figure has been given, the plant profile marks the value as a default:

```markdown
- **RFQ stale after:** 5 business days (default, not plant-set)
```

The limit can also be overridden with `MFG_RFQ_STALE_DAYS`, which works like the rate variables. Claude for Manufacturing calls this setting RFQ (request for quotation) staleness and keeps it in the plant's ERP scope.